# How advisor tool failures reach your application

The advisor tool (beta, type `advisor_20260301`) lets an executor model, the one generating the response, consult a stronger advisor model partway through a Messages API request. When that consultation fails, the request survives. The executor is handed an error in place of advice and carries on with the task unadvised:

```json
{
  "type": "advisor_tool_result",
  "tool_use_id": "srvtoolu_abc123",
  "content": {
    "type": "advisor_tool_result_error",
    "error_code": "overloaded"
  }
}
```

Seven codes can appear in `error_code`:

| Code | Cause |
| --- | --- |
| `max_uses_exceeded` | The turn used up the `max_uses` allowance in the tool definition, and later calls in that turn get the same code. |
| `too_many_requests` | The advisor's inference was rate-limited. |
| `overloaded` | The advisor's inference ran into capacity limits. |
| `prompt_too_long` | The transcript was larger than the advisor model's context window. |
| `execution_time_exceeded` | The advisor's inference timed out. |
| `model_not_found` | The advisor model named in the tool is not available. |
| `unavailable` | The advisor failed for any other reason. |

Rate limiting shows up in two different places, depending on which model hit the limit. A throttled advisor produces `too_many_requests` within the tool result of an otherwise successful response. A throttled executor brings down the entire request with HTTP 429. The advisor has no separate quota: its calls are drawn from the per-model bucket that direct requests to that model also use.

An application that watches only HTTP status codes therefore misses advisor failures. To see them, it inspects the `content.type` of each `advisor_tool_result` block.